Filing an insurance claim can be broken into four steps: read the intake document, follow the team's filing procedure, submit through the insurer's web portal, and keep the confirmation. Anthropic mapped these steps onto Claude Platform tools in a hypothetical example. The Files API supplies the intake document, a skill holds the procedure, the browser use tool handles the portal, and the confirmation is saved as a file. Code execution and web search, both already generally available, can join that loop. Anthropic called the example a claims agent.